**Q: Say the STEP import blows up, or we don't have Fusion hooked up that day. Is the quote dead in the water?**

The `rfq-to-quote` skill in the Claude for Manufacturing plugin has two alternatives for both situations. It can read the STEP file as text without CAD, with the result labelled unverified, or it can take a hand-entered feature list. The plugin's CAD adapter reference points to `rfq-to-quote/reference/design-step.md` for this.

Neither alternative involves a different CAD system, since the plugin has no fallback CAD backend: Fusion is the only one it reaches today. The normal STEP route, path C1, which imports the file as bodies into a new Fusion document, is itself unverified and has never been run through the connector.